New schedule or revised schedule? That question picks the endpoint in Claude Managed Agents (beta). When no deployment (an agent on a cron schedule) exists yet for the job, a `POST` to the collection path `/v1/deployments` makes one, and the operation is CreateDeployment. When a `depl_` ID is already in hand and its configuration needs adjusting, the `POST` goes to `/v1/deployments/{deployment_id}`, which is UpdateDeployment. One case rules out a revision: a deployment that has been archived can no longer be modified.